**Q: Our past consents all say "RESOLVED, THAT", while the template in the corporate-legal `/written-consent` skill says "BE IT RESOLVED". I expect our wording wins. Correct?**

Correct. The `/written-consent` skill in Anthropic's claude-for-legal repository tells Claude to match the house resolution language exactly. It lists the variants "RESOLVED, THAT", "BE IT RESOLVED" and "RESOLVED", and says to use whatever appears in the precedent (the closest prior consent) or the seed documents (the company's sample consents used for format). If yours use "RESOLVED, THAT", the draft should too. The skill also says not to switch formats within a consent, so one form should run through every resolution in the document.